Fable and Mythos models are among those supported for workflow runs in Claude Managed Agents (beta). A workflow run is one execution of a program that an agent writes to run many agents. The supported Fable models are `claude-fable-5-2`, `claude-fable-5-1`, and `claude-fable-5`. The supported Mythos models are `claude-mythos-5-2`, `claude-mythos-5-1`, `claude-mythos-5`, and `claude-mythos-preview`. Several Opus, Sonnet and Haiku models are supported too.